**Denied apps**

**Denied apps** is the list in the Desktop app's Settings where you set the apps you deny for computer use, the feature that lets Claude control apps on your screen. The Claude Code CLI uses that same Desktop list, provided you run Claude Code v2.1.339 or later. Computer use in the CLI is macOS only and needs macOS 14 or later. It is available on Pro, Max, and Ultra plans and in public beta on Team and Enterprise.